An open-source maintainer, Wei, has written one small Node program for GitHub and wants his Claude Code plugin to declare it directly in the manifest, token included as an environment variable.

In `plugin.json`, an inline MCP server sits under `mcpServers`, keyed by its name, with `command`, `args` and `env` entries. The plugin-dev manifest reference gives this example:

```json
{
  "mcpServers": {
    "github": {
      "command": "node",
      "args": ["${CLAUDE_PLUGIN_ROOT}/servers/github-mcp.js"],
      "env": {
        "GITHUB_TOKEN": "${GITHUB_TOKEN}"
      }
    }
  }
}
```

The key `github` is the server name. `command` is set to `node`, and `args` is an array containing the script path, written portably with `${CLAUDE_PLUGIN_ROOT}`. The `env` object sets `GITHUB_TOKEN` to `${GITHUB_TOKEN}`. Wei has one server in under 20 lines, the case for which the reference suggests the inline form.